Nadia's Claude Code panel offers a clickable shortcut to an analytics report, with every filter packed into the web address. With a few filters it works. With dozens, the code that draws her panel fails.

The panel belongs to a mod, a plugin whose `ui.render` hook returns a tree of elements. Some props have length limits, and the hook that returned a longer value fails:

- A `Link`'s `href` may be 2,048 characters.
- A `Code`'s `language` or `path`, a `Select` option's `value`, or a `Client`'s `module` may be 10,000 characters.

Her address is over the `href` limit. Nadia should check its length before returning the tree and use a shorter address when it passes 2,048 characters. If she adds a dropdown later, each `Select` option's `value` must stay within 10,000 characters.